A product manager reading feedback on the TRES Finance plugin for Claude Code wants to know what labels incoming items can carry, and where a remark about confusing documentation would land. The plugin's feedback skill, `tres-request-skill-update`, classifies feedback into seven categories: Bug report, Feature request, Improvement, New skill idea, MCP / data issue, Positive feedback and General feedback.

A New skill idea is a proposal for an entirely new skill. Positive feedback means something is working well and the user wants the team to know. General feedback takes anything else, such as workflow friction, confusion, documentation or onboarding, so the documentation remark belongs there. The category is chosen from what the user said and then confirmed with the user.